Four platforms carry the same beta feature: Claude Models on Google Cloud (Anthropic managed), Claude Platform on AWS, Amazon Bedrock, and the Claude API. Its sessions are stateful, so a transcript stays until its owner deletes it, and zero data retention (ZDR) eligibility exists only for self-hosted Managed Agents under Legacy ZDR. The feature is skills in Claude Managed Agents, filesystem-based expertise for agents, and its beta header is `managed-agents-2026-04-01`.